# Troubleshooting: Claude Sonnet 5.5 does not consult its advisor

**Symptom.** A coding agent runs Claude Sonnet 5.5 as the executor, the model doing the work, with Claude Opus 5.5 available as an advisor through the advisor tool. The advisor is a second model that the executor can consult. Across many tasks, few or no consultations occur.

**Check the effort level first.** Effort is the Claude Platform setting that exchanges cost for intelligence. With nothing set, Claude Sonnet 5.5 runs at `high`. Defaults vary across models, so an assumption carried over from another model may be wrong: Claude Opus 5.5 uses `medium`, while Claude Fable 5.2 uses `high` on the Messages API.

**What Anthropic observed.** A consult check ran one attempt on each of 20 problems from the SWE-bench Pro software engineering benchmark, using this same model pairing. It tested two effort levels, each with and without the system prompt that the advisor tool documentation suggests for coding tasks.

| Claude Sonnet 5.5 effort | Without the prompt | With the prompt |
| --- | --- | --- |
| `high` (default) | 0 of 20 problems | 0 of 20 problems |
| `xhigh` | 3 of 20 problems | 4 of 20 problems |

**Interpretation.** Zero consultations at `high` match the measured behavior of Claude Sonnet 5.5, and adding the suggested prompt did not change that result. Consultations appeared only at `xhigh`, and every one of them came on the attempts with the most turns.

**What to try.**

1. Record the effort level that the executor actually runs at.
2. Run a sample of your tasks at `xhigh` and count the tasks on which the advisor is consulted.
3. Sort the attempts by number of turns to see whether consultations cluster in the longest ones.

The check covered only 20 problems, so treat its rates as a guide and measure on your own workload.